A long-haul truck driver has been dealing with symptoms he can't explain, and a coworker mentions a testing membership that also has a listing for Claude. He wants to know how much testing is involved and what it is meant to do. The Function Health listing on the Claude marketplace answers both points, in Function's own terms. It says Function includes 160+ lab tests per year. The listing gives three purposes for those tests: monitoring 1,000+ diseases, helping to uncover possible causes of unexplained symptoms, and creating what it calls "a roadmap for feeling your best." The wording on symptoms is careful: the tests help uncover possible causes. These figures and aims are Function's claims as they appear on claude.com/marketplace/plugins/function.